**Three components of the Beehiiv plugin compared: audit-website, design-website and brand-newsletter**

The Beehiiv plugin in the Claude marketplace has three components that concern how a publication on the beehiiv platform is presented. They differ in what they act on and in whether they change anything.

| Component | Acts on | What it does |
|---|---|---|
| audit-website | A beehiiv website | Runs a read-only, scored audit |
| design-website | The draft of a beehiiv website | Applies a look from a palette and type plan |
| brand-newsletter | Post theme, post template theme and footer | Sets them to match the brand colours and style |

Inspection is the job of audit-website. Because it is read-only, it scores the site without altering it. The listing says that it checks for broken or disabled internal links, missing SEO (search engine optimisation) fields, navigation, redirect chains, image alt text and AI crawler visibility.

By contrast, design-website changes the site's appearance. Its stated aim is a distinctive look that fits the newsletter's subject, audience and voice. The publisher reviews a palette and type plan, and the look is applied to the draft from that plan.

The third component, brand-newsletter, works on post themes and the footer. It matches them to the publication's brand colours and style, and it can take its cue from a site URL, from a logo or from colours that the user provides.

The two styling components therefore start from different places. A reviewed palette and type plan drives design-website, whereas brand-newsletter works from brand material that the user supplies.